Skipping the Anthropic SDK does not rule out linking Claude API spans to your own OpenTelemetry trace. A Go program that builds its own HTTP request, or relies on some other client, adds the active span's trace context to the request headers itself. With `ctx` holding the span and `req` as the outgoing request, the method to call is `propagation.TraceContext{}.Inject`:

```go
ctx, span := otel.Tracer("my-service").Start(ctx, "summarize_issues")
defer span.End()

propagation.TraceContext{}.Inject(ctx, propagation.HeaderCarrier(req.Header))
```